Switching a data control on or off for a Google Cloud project, or replacing the key or bucket set for one of its regions, is done in the Claude API with a POST request:

```
POST /v1/organizations/providers/google/projects/{project_number}/data_controls
```

A request needs to cover only what should change, because omitted controls and regions stay as they are. Changing the bucket for one region, for example, leaves the other regions untouched when they are not included. This beta organization endpoint, listed under Providers, is called Update Google-Managed Project Data Controls.